The environment variable list in the Zoom plugin's guide "Automatic Skill Chaining: REST API + Webhooks" (anthropics/knowledge-work-plugins) has six entries for its Node.js orchestrator example, a small Express server that creates Zoom meetings and receives Zoom webhooks:

```text
ZOOM_ACCOUNT_ID
ZOOM_CLIENT_ID
ZOOM_CLIENT_SECRET
ZOOM_HOST_USER_ID
ZOOM_WEBHOOK_SECRET
PORT
```

Five of the names carry the `ZOOM_` prefix, and `PORT` is the only one that does not.